The support bot for an online furniture shop issues refunds through a custom tool. After a deployment, a refund call hangs, and the on-call engineer keeps restarting things at random. The session shows `idle` with the stop reason `requires_action`.

On Claude Managed Agents (beta) with a self-hosted sandbox, that state on a custom tool call has two possible causes, so two checks replace the guesswork.

First, the call may need tool confirmation, which means it waits for the engineer's side to confirm it. Second, nothing may be serving the tool. A custom tool has to be served by a worker (the process that claims and runs sessions on the shop's own host) or by a client. If neither one serves the refund tool, the call never returns. The engineer should look for an unconfirmed call, then verify that some running worker or client still serves that tool after the deployment.